**Q: Does `exceeds_200k_tokens` turning true in my Claude Code status line mean the context window is full?**

Not necessarily. `exceeds_200k_tokens`, a field in the JSON that Claude Code sends to a status line script, only reports whether the total token count from the most recent API response is above 200k. That total combines input, cache and output tokens.

The 200k mark is a fixed threshold. It stays the same regardless of the actual context window size, so it doesn't scale with the window your session has. To display how full the window is, read `context_window.used_percentage`, and read `context_window.context_window_size` for the maximum size in tokens.